A knowledge cutoff is the date up to which a Claude model's training data runs. Anthropic is constantly updating Claude's data, but every individual model still has a cutoff of its own. Claude Opus 5.6, for example, was trained on data up until October 2026, while Claude Haiku 4.5 was trained on data up until July 2025. A Claude model may not be aware of events or information from after its cutoff date.